Managing capacity and keeping access fair for all users can lead Anthropic to restrict usage in extra ways, such as monthly or weekly caps, or limits on how much a model or feature is used. Subscribers to the Claude Pro plan are subject to these discretionary limits on top of the plan's five-hour and weekly ones, and Anthropic makes no guarantee of uninterrupted service.